A print-on-demand shop sees two strange symptoms: some render requests from its agent go unanswered for a long time, and one poster was printed twice. The code answers tool calls only when the agent reports that it has stopped. That approach breaks in a Claude Managed Agents (beta) session with async tools, where the agent can continue working while a call waits for the application's answer.

In such a session, the `session.status_idle` event can come much later or never, and its `stop_reason.event_ids` list of waiting calls can be incomplete. Several idle events can also list the same call, which explains the duplicate poster. The fix is to answer each call when its own event, such as `agent.custom_tool_use`, arrives: send `user.tool_confirmation` if `evaluated_permission` is `ask`, then run an allowed custom tool and send `user.custom_tool_result`. Keeping a record of handled event IDs lets the shop run each call only once.